An overnight job in a bookstore's Rust back office uses a Claude agent to tidy product listings. One morning the developer finds that the agent stopped at a tool call and seems to be waiting for something.

The agent's toolset in Managed Agents (beta) was configured with `BetaManagedAgentsPermissionPolicy::auto()`. Under the `auto` permission policy, a tool call can pause for the developer's approval. The application gives that answer in the loop where it streams the session's events over SSE (server-sent events).

With the Anthropic Rust SDK, the developer writes the decision function, such as an `approve` that takes the tool's name and its input as a `serde_json::Value` (added with `cargo add serde_json`). It can ask a person or apply the shop's own rule. When nobody is watching the run, the loop should deny, and it should never allow every paused call.